**Which products Anthropic's DPA guidance covers**

Anthropic's guidance on its Data Processing Addendum (DPA) says that the DPA is automatically incorporated into the Commercial Terms of Service and is accepted when those terms are accepted. The guidance is written for Anthropic's commercial products, with Claude for Work and the Claude API as examples. Consumer products, for instance Claude Free and Claude Pro, are handled in separate guidance. Access to Claude through a third-party platform or service provider is governed by that platform's terms of service.